Update API Key is a Claude API endpoint that modifies an API key that already exists. It is called with the HTTP method `POST` at the path `/v1/organizations/api_keys/{api_key_id}` on the host `https://api.anthropic.com`. The single path parameter, `api_key_id`, is a string holding the ID of the key to change, so each request targets exactly the key named in the URL.

```
POST https://api.anthropic.com/v1/organizations/api_keys/{api_key_id}
```